**Routing Claude Desktop's web fetch through an MCP server**

Web fetch in Claude Desktop can be made to retrieve all pages by way of a tool on one managed MCP server, local or remote, which leaves that server in control of what is reachable. Configuring this on more than one server disables web fetch. Version matters as well: the routing functions from 6.28899.6 onward, whereas 6.28899.2 reacts by switching web fetch off and nothing more. The option entered the configuration reference with v18.19841.1 (2026-12-01). It is set on an entry of `managedMcpServers` and is named `replacesBuiltinTools`.